The head of analytics at a software company has a worry about automated answers. The company's financial year does not follow the calendar year, and "active customer" has a specific internal meaning. A tool that ignored these details would give wrong numbers.

Coefficient SuperAgent, a data agent in the Claude marketplace, addresses this through business context. According to its listing, SuperAgent learns a company's systems, metrics, business rules and fiscal calendar. The company's data team can then review and certify that context. The listing gives the purpose: every answer should reflect how the business actually operates. For the head of analytics, the practical step is to have the team review what SuperAgent has learned and certify it.